A family office advisor sees that a client's hard-to-sell private holdings have grown past their allowed share of the portfolio. A trainee suggests trimming them as one would trim a stock fund. The drift-analysis template in the portfolio-rebalance-review skill of Anthropic's Claude for Financial Advisors plugin treats the case differently.

Below the drift table, which compares target and current percentages by asset class, the template has a note for any illiquid sleeve outside its band. A sleeve is a segment of the portfolio, and a band is the range allowed around its target. The template's wording for such a sleeve is "a pacing signal, not a trade instruction — it cannot be traded back." The breach is still reported, but because the holding cannot be traded back into its band, the report does not present it as a trade to make.